**The MCP initialization handshake as SEP-2575 described it**

The initialization handshake was a mandatory 3-way exchange in the Model Context Protocol (MCP) at the time of proposal SEP-2575, "Make MCP Stateless", created 2025-06-18. A client and server had to complete it before any resources could be exchanged. It negotiated and established these pieces of information:

1. The MCP protocol version
2. The server capabilities and `serverInfo`
3. The client capabilities and `clientInfo`

SEP-2575 is now Final and kept as a historical record, so this describes the protocol it set out to change. The current MCP specification defines present requirements.